Claude Code, Anthropic's agentic coding tool, has a recommended installer for Windows that runs in PowerShell. The command retrieves the `install.ps1` script from claude.ai with `irm` and passes it to `iex`:

```powershell
irm https://claude.ai/install.ps1 | iex
```

In the README of the anthropics/claude-code repository, this is the Windows method labeled "Recommended".